`verify/`, `safeguards-data/verify/` and `transcripts/test-setup/` are the folders where checks on an Enterprise Frontier Safeguards (EFS) S3 bucket place test objects. "Test setup" and later checks write, read and delete one small object under `verify/` or `safeguards-data/verify/`. The transcripts check writes and deletes one under `transcripts/test-setup/`. The checks also read the bucket's configuration and try the IAM roles, and some of those tries are designed to be refused.